Failed requests and lost session files are what an operator risks by upgrading self-hosted Claude Managed Agents from 0.16.0 or earlier without considering the network components in the path. The order is important, so hold off on both the upgrade and any proxy change at first. If traffic passes through a proxy, a firewall that applies path rules, or a model gateway, complete the steps for proxies, firewalls, and model gateways beforehand.